**Q: I use Claude Code every day. Can it wire prompt caching into the Claude API code I already wrote, or is that a manual job?**

It can do it from one prompt. Claude Code ships with the Claude API skill, which can add prompt caching to an existing integration. Prompt caching lets a request read a repeated prefix from the cache instead of paying the full input price for it. Give Claude Code this prompt:

```text
/claude-api add prompt caching to this integration
```

If you'd rather not manage cache breakpoints at all, the Claude API also offers automatic caching, which places them for you. Either route takes little setup work.